`anthropic::platforms::google_cloud::Client` is the Rust SDK client, in beta, for Claude Models on Google Cloud (Anthropic managed), the Anthropic-operated Claude API reached through a Google Cloud project. Add the `anthropic` crate with the `google-cloud` feature turned on, then construct the client by calling `from_env()` followed by the `?` operator.

```bash
cargo add anthropic --features google-cloud
```

```rust
let client = anthropic::platforms::google_cloud::Client::from_env()?;
```